**Q: I'm new to multi-agent setups. What kinds of tasks are a good fit for having one agent draft and another critique until it's right?**

That setup is the evaluator-optimizer workflow: a generator agent produces output, an evaluator agent checks it against criteria, and the generator revises. In "Common workflow patterns for AI agents—and when to use them" (March 5, 2026), Anthropic suggests considering it in three situations. One is code generation with specific requirements, such as security standards, performance benchmarks or style guidelines. Another is professional communications where tone and precision matter. The third is broader: any scenario in which first-draft quality consistently falls short of what you require.